Section 10.3, Abbreviations, of FDA-Clinical-Protocol-Template.md in Anthropic's anthropics/healthcare repository lists the abbreviations used in the clinical trial protocol template itself. Its instruction says the list "should be customized for each protocol (i.e., abbreviations not used should be removed and new abbreviations used should be added to this list)." Entries run from AE (Adverse Event) to US (United States).